A Plugin's latest version and its served version are not always the same. One sample Plugin has `pluginver_01KaZmQpRsTuVwXyZ2b4c6d8` as its latest version and `pluginver_01K9wPcHd4Rm2Tx8Vq6Ln3Sb` as its served version, with a pinned flag set to `true`. A Claude Enterprise organization can compare the two by reading `latest_version_id` and `served_version_id`, and can check the flag in the boolean `served_version_pinned`. All three appear in that Plugin's response from Get Plugin, `GET /v1/organizations/plugins/{plugin_id}`, in the Claude API's Plugins API.